# Questions and Answers: A Dashed Rule on a Pitch Slide

These answers follow the PowerPoint XML reference in the pitch-deck skill of the Pitch Agent plugin, from the anthropics/financial-services GitHub repository. Coordinates are in EMUs, the unit PowerPoint's OOXML format uses for position and size.

**Which element makes a line dashed?**
On a shape whose geometry is `<a:prstGeom prst="line">`, the tag `<a:prstDash val="dash"/>` does it. It sits within `<a:ln>`, following the fill:

```xml
<a:ln w="12700">
  <a:solidFill>
    <a:srgbClr val="E67E22"/>
  </a:solidFill>
  <a:prstDash val="dash"/>  <!-- Dashed style -->
</a:ln>
```

**How thick is that line, and must it be this color?**
The width `12700` equals 1 point. The color `E67E22` is a stand-in that should be swapped for the template's brand color.

**What keeps the example line horizontal?**
Its extent has zero height:

```xml
<a:xfrm>
  <a:off x="500000" y="4500000"/>
  <a:ext cx="5000000" cy="0"/>
</a:xfrm>
```

**Where does it fall relative to other slide elements?**
The reference lists typical (X, Y) positions: the title at 342583, 286603; the subtitle at 402591, 1767390; the footer at 342583, 6435334; and a top-right logo at 10800000, 200000. The example's Y of 4500000 lies between the subtitle's and the footer's. Running from X 500000 for 5000000 EMUs, it ends at 5500000, well short of the logo's X.

**Can the whole line be written by hand in XML?**
The reference says no. Its patterns are for reference and targeted modification of existing elements, and shapes should first be created with python-pptx. Direct edits should be made on a backup copy, never on the original file.